An architect at an insurance-quoting firm has sketched how three teams will share Claude: engineers get developer access, analysts get separate API keys, and support staff get limited access. The sketch came from a colleague's setup, but this firm intends to deploy on Claude Platform on AWS.

The sketch is a team-isolation design built on workspaces, the units that separate teams or projects inside a Claude Platform organization. It rests on two mechanisms: workspace roles, which govern a member's access, and API keys. Both work differently on Claude Platform on AWS, and the same is true of Claude Models on Google Cloud (Anthropic managed).

Before planning workspaces for either platform, the architect should read Anthropic's "Access on cloud platforms" guidance and check each role and key assumption against it. One related difference concerns cost control: on both platforms, spend limits are not available for the default workspace.